A classroom robot kit moves a small rover through functions like "turn" and "drive forward," and it animates each step on screen before the next begins. The developer added "one action at a time, please" to the prompt because a single reply could request several moves.

That is parallel tool use: one Claude response can call several tools at once. The Messages API has a request setting for limiting it. In the Python SDK, with the rover's function definitions in `tools` and the conversation in `messages`:

```python
response = client.messages.create(
    model="claude-opus-5-6",
    max_tokens=1024,
    tools=tools,
    tool_choice={"type": "auto", "disable_parallel_tool_use": True},
    messages=messages,
)
```

This `tool_choice` value asks Claude for at most one tool call in each turn. The type stays `auto`, so Claude still decides whether to call a tool or reply directly, and a turn may contain no call.